**Shortcuts that leave the old retention in force**

Three shortcuts are ruled out when sandboxes return after a self-hosted Claude Managed Agents database restore with workspace retention set to `0`. `docker compose start` holds on to the previous value, `helm rollback` can push it back up, and the dispatcher must not be scaled up ahead of the upgrade. Compose users run `docker compose up --build -d`. Kubernetes users run `helm upgrade` per sandbox chart release, which starts its dispatcher, adding `--force-conflicts` on a rerun only when the conflict concerns nothing but `.spec.replicas`.